**Q: Safety aside, does Claude Code's auto mode help teams get more done? Is anyone using it for real?**

Anthropic said in August 2026 that it does. Because a classifier checks tool calls in place of permission prompts, auto mode lets Claude work autonomously for longer stretches. According to Anthropic, this makes models built for long-running work, like Claude Opus 5, more practical to leave running for hours on large tasks. It also gave an output figure: among Teams & Enterprise adopters, auto mode users shipped about 25% more PRs (pull requests). For production use, Anthropic named Adobe, Nuro, Gusto, and Garner Health as companies where teams already ran auto mode as their production default.